An engineer who wants to know about cryptographic standards such as FIPS before supplying an encryption key to Anthropic has a specific document to read. It concerns customer-managed encryption keys, where your key wraps the data keys protecting what Anthropic stores. Open the Trust Center at https://trust.anthropic.com/resources and look for the CMEK whitepaper.